`no encryption key is configured` in the Docker Compose log of a self-hosted Claude Managed Agents rollback tells you to give the old release the encryption key that you added while upgrading. Any secrets still unencrypted have to be encrypted too, since a server with a key can't use them. The fix has four steps:

1. Copy the `CMA_STORE__CREDENTIALS_ENCRYPTION_KEY` line from the new `.env` into the old `.env`.
2. Run `docker compose down` in the old Compose directory.
3. From the new Compose directory, start the server and encrypt the secrets with the `cma-server` binary's `reseal` command.
4. Redeploy the old release.